Transparent decisions and participation by the community are the two goals behind the way the Model Context Protocol (MCP) project is governed. To reach them, MCP uses a formal governance model, which describes both the organization of the project and the manner in which its decisions get made.